Waiting for review does not lock your skill in Claude. On a Team or Enterprise plan where the organization reviews skills before adding them to its library, your own copy stays usable and editable, and the request can be withdrawn. Approval is announced by email, and the skill displays whether it is pending, published, or marked changes requested along with the reviewer's note. This applies to skills submitted with "Publish to org."